When Claude still needs output that had to be cut from a request, a later tool call can carry it. A tool that reports the status of the work is one way to do this. The need arises in the Claude Messages API because several fixes for async tool errors involve removing blocks or whole results, and removed content isn't passed to Claude. Dropping the extra `tool_result` behind the 400 error `was sent after the call ended` is one such fix.